**Decision guide: which Anthropic data deletion guidance applies to you?**

The Anthropic Privacy Center treats commercial products and consumer products separately. Work through these questions to find the guidance that fits your Claude account.

**1. Is your plan Claude Free, Pro, Max or Ultra?**
Anthropic classes these four as consumer products. Read the consumer guidance in the Privacy Center, because the guidance on deleting Team and Enterprise data is not written for them.

**2. Do you use Claude Code from an account on one of those four plans?**
The answer stays the same. Claude Code used from a Free, Pro, Max or Ultra account falls under the consumer guidance.

**3. Do you use a commercial product, such as Claude for Work or the Anthropic API?**
The guidance on deleting data sent via Team and Enterprise plans is about this group of products. For data sent via the API, the Privacy Center also has separate guidance on deletion.

**4. On a Team or Enterprise plan, is your question about data beyond what the product shows?**
In addition to the conversation history displayed in the product, Anthropic retains data in its backend systems. Look up the retention terms, which the Privacy Center describes separately.

**5. Does your organization want to choose how long its data is retained?**
Customers on the Enterprise plan can set custom retention timelines for their organization's data. Anthropic names this option for Enterprise plan customers specifically.